**I'm building a live streaming integration for Zoom and need the token to join a meeting for streaming. What should I be requesting?**

The API is called Get a meeting's join token for live streaming, and two classic OAuth scopes are associated with it: `meeting_token:read:live_streaming` and `meeting_token:read:admin:live_streaming`. The classic scopes reference in the Zoom plugin for Claude, kept in `anthropics/knowledge-work-plugins` and based on Zoom's developer docs, describes both with the same words, "View live streaming meeting token information", and lists that one API under each. These scopes start with `meeting_token` rather than `meeting`. The similarly named Get meeting's token is a separate API, which is listed under `meeting:read` and `meeting:read:admin`.